Proving value right away is a requirement when an owner finishes connecting a tool through Zapier during onboarding: real data is to be pulled directly after the connection completes. In the sample conversation with a made-up HVAC repair owner, Claude announces "Let me pull your open work orders right now" and runs the `business-pulse` skill. The requirement is one of the Branch C pass criteria in the example file for `smb-onboard`, the onboarding skill of Anthropic's Small Business plugin.